A developer audits a language-practice chatbot on the Claude API with Claude Haiku 5.5, finds that no reasoning was dropped, and wonders whether the app is healthy or the test was empty.

Preserved thinking checks replayed `thinking` blocks against the conversation that produced them, so a test in which few turns send thinking back says little. A baseline for the audit therefore records three things: the share of conversations with a break, the distribution of first-break turns, and replayed-thinking coverage, which shows how much of the tested slice actually sent thinking back. If the slice replayed thinking on most turns and nothing was dropped, the result is "no changes recommended". That is a successful outcome, and the developer can report it plainly. If coverage was low, the condition for that conclusion has not been met.